**Test users** is the list that decides who can sign in to a new Sign in with Claude app, the beta OAuth app type created in the Claude Console. Every new app begins in testing, and during testing only the people on this list get through. The app's creator counts as a test user from the start. Everyone else, colleagues included, has to be added: open the app's **Settings** tab, find **Test users**, type each person's Claude account email address, click **Add**, and finish with **Save changes**.